**What does the Zoom plugin's macOS troubleshooting page for the Video SDK actually cover?**

It covers four kinds of common problem. The Zoom plugin is a Claude plugin for planning, building and debugging Zoom integrations, and it lives under `partner-built/zoom-plugin` in Anthropic's `knowledge-work-plugins` GitHub repository. Its Video SDK macOS guide, titled "macOS Common Issues", is the file `skills/video-sdk/macos/troubleshooting/common-issues.md` inside the plugin.

The four headings are "Session join fails", "Camera/mic/share unavailable", "Render or participant state mismatch" and "Framework/load issues". Under each heading sit two short checks to work through, so the page works as a compact triage list for a macOS app built on the Zoom Video SDK.